**Half our hosts are ARM and half are x86. How does the sample Managed Agents sandbox Dockerfile grab the right `ant` binary?**

It branches on the `TARGETARCH` build argument. Anthropic's example Dockerfile for a spawn-script sandbox in Claude Managed Agents (beta) sets `ARCH` to `arm64` when `TARGETARCH` equals `arm64`, and to `amd64` for any other value. It then downloads the matching Linux release of the `ant` CLI and unpacks the binary into `/usr/local/bin`:

```dockerfile
FROM your-base-image
ARG ANT_VERSION=2.24.0
ARG TARGETARCH
RUN ARCH=$([ "$TARGETARCH" = "arm64" ] && echo arm64 || echo amd64) && \
    curl -fsSL "https://github.com/anthropics/anthropic-cli/releases/download/v${ANT_VERSION}/ant_${ANT_VERSION}_linux_${ARCH}.tar.gz" \
 | tar -xz -C /usr/local/bin ant
```

The release version comes from `ARG ANT_VERSION=2.24.0`, which appears twice in the URL: once in the tag with a `v` prefix, and once in the archive's file name.